A dental-supply wholesaler's developer assumed that trouble with piece-by-piece delivery would only affect big answers. So when the reorder agent failed on one-word confirmations too, she ruled it out. The relay's log, though, shows it turning away each call that asks for incremental output.

In self-hosted Claude Managed Agents, a model gateway (the relay for model calls) that refuses streamed calls makes every turn fail while streaming is on. Reply length makes no difference.

She should first try to make the gateway accept streamed calls. If she can't, she turns off streaming:

1. Raise the read timeouts of the gateway and its proxies to match `limits.model_call_timeout` (20 minutes by default).
2. On another provider, remove settings that `gateway` doesn't accept, such as `inference.model_fallback`, or the server won't start. Then switch to the `gateway` provider.
3. Set `inference.gateway.streaming` to `false` and apply the change.